Transcripts of Claude Managed Agents sessions remain stored until you delete them, because a session is a stateful resource. Running tools in a self-hosted sandbox (beta) on your own infrastructure leaves that behavior in place. The feature's data handling status is therefore listed as not eligible for zero data retention (ZDR), with self-hosted Managed Agents under Legacy ZDR as the one exception.